**I'm fairly new to the Claude API's cost analytics, and I keep running into `BetaAnalyticsCostGroup`. I assumed that's where the dollar figure for a row lives. Have I got that right?**

No, that object describes the breakdown and not the money. In the beta organization analytics cost endpoint, `/v1/organizations/analytics/cost`, a `BetaAnalyticsCostGroup` holds the dimension values that one cost row is broken out by. A dimension is an attribute used to divide cost into rows, and the group's dimension values include `cost_type` and `token_type`. The cost of the row is represented by a different object, `BetaAnalyticsCostMetrics`. Read the group to find out which slice of your organization's cost a row covers.